**Is `toolset_name` only something Claude sends to me?**

I noticed `"toolset_name": "computer"` on the `tool_use` blocks from `computer_toolset_20260801` (Claude API) and took it for a one-way label. My replies carry only the ID and content.

It travels in both directions. Put it on the result for every member call, whether the action succeeded or failed. In Python, with `block` as the call you're answering:

```python
result = {
    "type": "tool_result",
    "tool_use_id": block.id,
    "toolset_name": "computer",
    "content": "typed: quarterly report",
}
```

`tool_use_id` echoes the call's `id`. For `content`, supply either a string, as above, or a list of content blocks, which is how a screenshot image goes back. An error result keeps these same fields and adds `"is_error": True`.